**Sourdough rests between every question**

Home bakers message a bread coach on Claude Sonnet 5.5 after each fold of the dough, and every fold follows a rest of thirty to forty-five minutes. The developer planned a background timer that re-sends the last request throughout each rest so the recipe context stays stored.

Those re-sends are keep-alive requests for the Claude API's default 5-minute prompt cache, and this traffic is the wrong shape for them. On Claude Opus 5.5 and Claude Sonnet 5.5, when a pause of more than 5 minutes precedes every turn and few pauses run over an hour, the 1-hour cache duration is the one to buy.

Anthropic's measurements on both models show why: keep-alive cost a few percent more than the 1-hour duration at 6-minute pauses, and over 50% more at 45-minute pauses. The bread coach should drop the timer and start each conversation on the 1-hour duration.